`hover` and `left_click_drag` are pointer tools in the browser toolset of Anthropic's beta Messages API. `hover` moves the cursor to a coordinate or element without clicking, and its `target` is a `BetaBrowserClickTarget`, which allows either form. `left_click_drag` presses at `from`, drags to `target` and releases. Both of those fields must be coordinate targets (`BetaBrowserCoordinateTarget`).

```json
{
  "name": "left_click_drag",
  "toolset_name": "browser",
  "input": {
    "from": {"type": "coordinate", "x": 100, "y": 200},
    "target": {"type": "coordinate", "x": 400, "y": 200}
  }
}
```